Project tags gives an eligible Claude Enterprise organization a view of spend broken down by tag. A tag here is a code the organization already uses, such as a charge code, applied to projects, chats, and sessions. The breakdown can be read in two places: in organization settings or through the API. Anthropic describes it as covering most of the spend of the tagged items, which is not a claim that it covers all of it.